**10x Genomics integration for Claude**

10x Genomics is an integration in Claude for Life Sciences that turns single cell and spatial analysis into a simple, conversational workflow. It serves two groups: biologists can analyze their own sequencing data, and core labs can quickly perform batch processing. The integration is available as a Desktop Extension, so it is accessed in the Claude Desktop App.